Freight quotes from carriers take minutes, and a shipping broker wants its assistant to keep chatting while they load. The conversations already contain Claude's reasoning from earlier turns, some requests send `thread`, and the developer fears having to strip both out.

Async tools on the Claude Messages API fit the goal and need no beta header of their own. Answer the quote call at once with a `tool_result` whose `status` is `"running"`, send the outcome later, and declare the wait tool in `tools` on the first request.

Thinking blocks in earlier responses are supported. Check the rules for async tools before adding or editing the wait tool entry in a conversation that has started, or before editing or dropping an earlier call or result. The `thread` request field is supported with limits, which should be checked before sending it.